# Decision Guide: Enrolling a Contact with Common Room compose-outreach

Once a seller asks to send, the compose-outreach skill in the partner-built Common Room plugin (Anthropic's knowledge-work-plugins repository) sets out a series of checks for Claude.

**How many contacts are there?** For more than 10, or for a filter in place of names, the job is handed to the contact-actions skill.

**Does the contact have a Common Room contact ID?** Enrollment cannot proceed without one. A target found through web search or Prospector needs saving first, so Claude offers to do that with commonroom_create_object.

**Is the Sequences category enabled?** If it is disabled, Claude stops and explains that a workspace admin can allow it. Otherwise Claude uses the destinations listed by commonroom_list_action_destinations (action enroll_in_sequence) and recommends the sequence whose name or steps fit the hook, giving its reason.

**Does the provider need a sending mailbox?** If so, Claude asks for one. Zoom Engage sends as the seller by default.

**Does the destination use RoomieAI prompts?**

- If it does, Claude gets each contact's draft with commonroom_get_message_drafts, at most 10 contacts per call, compares it with the hook and proposes edits that keep the admin's prompt and voice. It shows the final snippets and explains two things: they fill RoomieAI slots in the sequence's own template, not the whole email, and the edits stay on the contact and are used in later enrollments.
- If it does not, Claude says that the sequence's existing content is what gets sent, not the email it drafted.

**Has the seller approved?** A single approval covers contacts, sequence, sender and final snippets. Claude then calls commonroom_enroll_in_sequence with contactIds and the edited messages, stating that real outreach goes out on the sequence's schedule.